A crossword publisher lets an agent on Claude Fable 5 rebuild its puzzle app over a long unattended run. The lead developer wants each update to tell finished work apart from guesses, and she needs wording for the prompt.

A progress-audit prompt ties every claim to tool output from the current session:

```text
Before reporting progress, audit each claim against a tool result from this session. Only report work you can point to evidence for; if something is not yet verified, say so explicitly. Report outcomes faithfully: if tests fail, say so with the output; if a step was skipped, say that; when something is done and verified, state it plainly without hedging.
```

It covers four cases. An untested timer feature is flagged as unverified. A failing grid test is reported with its output. A skipped font migration is admitted. A verified scoring screen is declared done with no hedging.